**The AP2 "Trusted Surface" role in the fraud-review notebook**

The "Trusted Surface" is the AP2 (Agent Payments Protocol) role that the Python notebook plays in the Claude Cookbook's fraud-review example for Claude Managed Agents. It generates a fresh keypair on each run and attaches signed mandates, the credentials proving user authorization, to the pending cases listed in `PENDING`. `AGENT_PK` is the hex-encoded public key. The private key remains in local Python state and never reaches the agent, a tool result or the database.

```python
from cryptography.hazmat.primitives.asymmetric import ec

ts_private_key = ec.generate_private_key(ec.SECP256R1())
mandates = attach_mandates(coll, PENDING, agent_pk=AGENT_PK, ts_private_key=ts_private_key)
```